**Q: I've got Replay Theater running in Claude Code and asked Claude to change a few files. How will I know there's something to look back at?**

Watch the area just above the prompt. When a turn with file edits ends, the Replay Theater mod shows a one-line hint there with the number of edits and a Replay button. After a turn with five edits it looks like this:

```text
▶ Replay: 5 edits (press r)  [ Replay ]
```

The hint leads to the replay pane, which shows the edits one diff at a time. That band above the prompt is shared between mods, so if another mod also draws there, only one of them shows.